**Q: I'm writing a parser for the index in a Compliance API Artifact version ZIP. What top-level fields should it expect?**

The index is `files.json`, found in the top-level folder of an archive from `GET /v1/compliance/apps/code/artifacts/{artifact_id}/versions/{version_id}` with `multi_file_format=zip`. It includes these fields:

- `artifact_id` and `version_id`: the IDs, as in the request.
- `title`: the title of the version in the archive, or that version's ID when no title is kept.
- `created_at`: when the version was published (RFC 3339, UTC), or null when that is not known.
- `files`: one entry for each file under `files/`.
- `omitted_files`: the version's files left out of the archive.

Your parser needs to accept a null `created_at` and a `title` that equals the version ID.